Naming a Sonnet model as a helper to Claude Opus 5.6 is something to undo if your Messages API code comes from Claude Sonnet 5.6 or Claude Sonnet 5.5. Find each place where a Sonnet model serves as an advisor or a fallback, and replace it. A different group of starting models, Claude Sonnet 5 and Claude Opus 4.6, 4.7, and 4.8, has two points to cover: the advice comes back encrypted, and a supported advisor has to be used with the advisor tool.